Someone inheriting a poetry-workshop app finds a dated string, `fast-mode-2026-02-01`, attached to its Claude Opus 5 requests and wonders whether it is leftover clutter that can be deleted.

The string is a beta header. On Claude Platform, beta headers let a request use experimental features and new model capabilities before they become part of the standard API. This one belongs to fast mode, which delivers up to 2.5x higher output tokens per second at premium pricing.

For this app it should stay, provided the requests set `speed: "fast"`. The header is required for fast mode Messages API requests to Claude Opus 5, where the feature is a research preview on the Claude API, accessed by contacting the account manager. Should the app move to Claude Opus 5.5 on the Claude API, fast mode is available there with no required beta header listed.